A consultant is tired of explaining the same project background to his agent every morning. Each new session starts blank, and he wants to learn how to make knowledge carry over from one day to the next.

The Code with Claude workshop "Agents That Remember" starts from that same condition: a Managed Agent that is visibly amnesiac across sessions. It lives in the `agents-that-remember/` folder of the anthropics/cwc-workshops repository.

The workshop layers in memory primitives, its building blocks for memory, one at a time. First comes a memory store, which provides cross-session persistence. Next comes the Dreaming Service, which consolidates past transcripts. The store addresses the consultant's blank mornings, and the Dreaming Service works on the record of earlier sessions. The workshop describes the whole path as going "goldfish to colleague" in 45 minutes.